An online course platform sorts learner messages with Claude into three buckets named "Help", "Problems" and "General". Results look arbitrary. When the developer asks two agents where "I can't find my certificate" belongs, they disagree as well.

The buckets are the first thing to fix. In ticket routing, Claude's ability to route effectively is directly proportional to how well-defined the system's categories are. A well-defined list of user intent categories, meaning labels for what the customer wants, is therefore crucial for accurate classification. The developer should replace the vague buckets with clearly defined ones and use them in the classification prompt for the Claude API. Example categories to borrow include account management, with subcategories such as account access issues and subscription changes, and user guidance, with how-to questions and feature usage assistance.